**How the `userMessages()` queue generator works (TypeScript Agent SDK)**

`userMessages()` is a prompt generator for a chat interface built on the TypeScript Claude Agent SDK. Each pass of its loop calls `pending.shift()`. It yields a user message when it gets text, returns when the array is empty and `closed` is true, and otherwise waits on a promise whose resolver is stored in `wake`. Both `pushMessage()` and `closeInput()` call `wake?.()` to end that wait.

```typescript
import type { SDKUserMessage } from "@anthropic-ai/claude-agent-sdk";

const pending: string[] = [];
let wake: (() => void) | null = null;
let closed = false;

function pushMessage(text: string): void {
  pending.push(text);
  wake?.();
}

function closeInput(): void {
  closed = true;
  wake?.();
}

async function* userMessages(): AsyncGenerator<SDKUserMessage> {
  while (true) {
    const text = pending.shift();
    if (text !== undefined) {
      yield { type: "user", message: { role: "user", content: text }, parent_tool_use_id: null };
    } else if (closed) {
      return;
    } else {
      await new Promise<void>((resolve) => (wake = resolve));
      wake = null;
    }
  }
}
```